**Visual styling requests in `<frontend_aesthetics>`**

Within Anthropic's `<frontend_aesthetics>` sample system prompt, suggested for Claude Opus 4.5 and Claude Opus 4.6 frontend work, three bullets deal with static appearance. Typography calls for fonts that are beautiful, unique and interesting. Color & Theme asks Claude to commit to one cohesive aesthetic, hold it steady with CSS variables, pair dominant colors with sharp accents, and draw on IDE themes and cultural aesthetics. Backgrounds asks for atmosphere and depth in place of solid colors, achieved by layering CSS gradients, using geometric patterns or adding contextual effects that match the overall look.